**Letting Claude refer to earlier spoken turns**

For Claude to draw on something a user said a few turns earlier in a voice conversation, the application has to keep the history of the exchange from turn to turn. Streaming text and audio quickly does not cover this, so a production system built with Claude and ElevenLabs must solve it separately. The Claude Cookbook notebook "Low latency voice assistant with ElevenLabs" lists the requirement under the heading Conversation State.